Dynamic workflows in Managed Agents let an agent write a workflow and start runs of it. The workflow the agent writes starts the run's agents, and those agents spend tokens. A cost profile therefore asks whether the agent starts workflow runs. If it does, the workflow should be read before any change is made to the agent or to the application code. Reading it is a paid model call.